**Q: The Claude Cookbook calculator filters the expression with a regex before evaluating it, so I can ship that function as is, right?**

No. The Python recipe "Using a calculator tool with Claude" (Claude Cookbook, April 3, 2024) warns that calling `eval` on the expression Claude outputs is bad practice and appears there for demonstration only. The warning stands even though the function filters its input. Leaving out the error handling, `calculate(expression)` works like this:

```python
import re

def calculate(expression):
    expression = re.sub(r"[^0-9+\-*/().]", "", expression)
    result = eval(expression)  # demonstration only
    return str(result)
```

The regular expression removes every character except digits, the operators `+ - * /`, parentheses and periods. What remains goes to `eval()`, and the result is returned as a string. For production code, the recipe says to use a safer alternative such as `ast.literal_eval` or a math parser.